**Which connected server is failing, and how**

Fatima administers an agent on Claude Managed Agents that uses tools from three outside servers over MCP (Model Context Protocol). When staff say "the integration is down", she tests each server by hand.

The session's `session.error` events name the culprit. The Claude API's beta List Events endpoint (`GET /v1/sessions/{session_id}/events`) reports MCP trouble under two error types. `mcp_connection_failed_error` means connecting to an MCP server failed, and `mcp_authentication_failed_error` means authentication to an MCP server failed. Both include `mcp_server_name`, which identifies the affected server, plus `message` and `retry_status`:

```json
"error": {
  "type": "mcp_authentication_failed_error",
  "mcp_server_name": "inventory",
  "message": "...",
  "retry_status": { "type": "exhausted" }
}
```

From this example, she knows to look at authentication for the `inventory` server and leave the other two alone.